Lena manages a restaurant kitchen and already has next week's priorities in a doc that Claude made. Her workaround for tracking progress is a printed copy taped to the wall, which the morning and evening shifts mark differently and which she cannot see from home.

She doesn't need a new chat. Claude can create additional artifacts, meaning pieces of work such as docs and trackers, from the same conversation. Lena asks:

"Build a tracker from this doc with checkboxes for each priority. Make sure the check marks update and save so the whole team sees the same list, even after closing."

The second sentence spells out that the check marks should persist and be common to everyone. When the tracker is ready, she adds her teammates. Her Claude plan determines what she can make and share.